Guests at a chain of hostels leave reviews, and a PHP back office drafts replies with Claude. The developer already times the whole "draft reply" job with OpenTelemetry, but wants to see the Claude portion as part of that job, not as a separate entry in the trace viewer.

A span is one timed operation in a trace, and spans can contain other spans. With the Anthropic PHP SDK, making the SDK call from inside one of the application's own spans gives three levels:

1. the application's span, here the reply-drafting job;
2. the SDK span, contained in the application's span;
3. the Claude API span, contained in the SDK span.

In practice, the job starts its span, calls `$span->activate()`, makes the SDK call, and only afterwards runs `$scope->detach()` and `$span->end()`. A tracer provider must be registered before the first call that should be traced.